Whether an old Claude API credential must be cleared first depends on where the new one is set. This applies to the Anthropic C# SDK v13, which uses API version `2026-10-21`. When copying a client, nothing needs clearing: a modifier passed to `WithOptions` can say `AuthToken = token`, and the client's key or other credential is replaced. That route does nothing on v13-based cloud platform clients, which ignore such a key or token. When editing options you constructed yourself, assign `null` to the old credential before the new one goes in, which is the rule for hand-built `ClientOptions`.